A piano teacher whose husband earns a salary reads a sample tax estimate and asks whether the percentage it uses for federal income tax would fit their family. It might not, and the sample says so.

The quarterly estimate example in the tax-season-organizer skill of Anthropic's Small Business plugin uses an assumed federal bracket of 22% and flags it for confirmation with an accountant. Its summary line reads:

```
Assumed bracket: 22% (confirm with accountant — household income affects this)
```

Two reasons are given. Household income affects the bracket, and the effective rate may differ, as the assumptions list notes with "Federal bracket: 22% (effective rate may differ)". The example's federal estimate of USD 29,033 is USD 131,968 × 22%, so it depends directly on that assumption. The teacher should have her accountant confirm the bracket before relying on such a figure.